The streamable HTTP transport is one of the ways that a Model Context Protocol (MCP) client and an MCP server exchange messages. It lets a client connect to a server that is hosted remotely, using HTTP connections. In a typical arrangement, the MCP client runs on a person's computer and the MCP server runs on a remote machine, and the two send JSON to each other over HTTP in both directions.